**I spent an afternoon tweaking my campaign's HTML in Poptin. If I attach a template with the Email Campaigns - Automations.app plugin, I assume those edits get wiped?**

That is what the skill is written to avoid. In Email Campaigns - Automations.app, a plugin on the Claude marketplace, templates are handled by `apply-poptin-email-template`. Its listing describes it this way: "Find, preview, and attach a Poptin gallery or saved email template to a campaign without discarding edited HTML." It works with two kinds of template, those from the Poptin gallery and saved email templates, and it can preview a template as well as attach one. The plugin is instruction-only, with Poptin connected separately.